**Troubleshooting: a fallback credit retry is rejected by the Claude API**

**Context.** Claude Platform lets a refused request fall back to another model, and this can be done on the server or in the SDK. A fallback credit retry is a retry that carries a credit token.

**Symptom.** The application sent a fallback credit retry, and the Claude API rejected the credit token. The application still needs an answer to its request.

**Recovery.** Step down through simpler retries. The recovery is a sequence of attempts in which each one is simpler than the attempt before it.

**Pitfall.** A recovery can end up running server tools twice. Server tools are tools that execute on the server side as part of a request. The step-down pattern is meant to get past the rejected token without that duplicate execution, so a recovery path that repeats the tools has missed one of the pattern's two goals.

**Checks before shipping the fix.**

1. Does the code have a path for the case where the API rejects the credit token?
2. Does that path move to a simpler retry at each step?
3. Does the path avoid running server tools a second time?

**Related reading.** For the earlier stage of the problem, Anthropic's cookbook has a guide titled "Classifier fallback and billing for Claude Fable 5". It covers detecting a refused request and falling back to another model, whether on the server or in the SDK.